**"Threat intelligence enrichment agent"**

Jannet Park's Claude Cookbook recipe, dated April 2026, builds an agent that autonomously investigates IOCs (indicators of compromise). The agent queries multiple threat intel sources, cross-references the findings and maps them to MITRE ATT&CK. Its output is structured reports for SIEM and SOAR integration. The recipe carries the Tools, Agent Patterns and Cybersecurity tags.